The rfq-to-quote skill of Claude for Manufacturing instructs Claude to print every document it produces in full in the reply. Saving a copy as Word or Excel is allowed, `.txt` is not, and a file may never replace the reply, because a document that exists only on disk has been neither seen nor checked. Two further rules apply: a record handed to another skill is saved and summarised rather than pasted as raw YAML, and the name on an approval is asked for, never taken from the account.